The `name` parameter of Create RBAC Group (`POST /v1/organizations/rbac_groups`, a beta Claude API endpoint for Claude Enterprise organizations only) is not uniqueness-enforced. The API accepts a name even if an RBAC Group in the tenant already uses it. A script that must avoid duplicates cannot count on the endpoint to reject a repeated name such as `"Engineering"`.